**How long an unfinished Claude turn stays resumable**

An earlier resuming request can be sent again only for a limited time, because the token that it carries expires. After expiry, the application continues without that token: it can start the turn again, or prepare the complete blocks and add a `user` message asking Claude to continue. The expiry comes from the lifetime limit on the resumption token, which has a size limit too. Both limits are part of Resumable Messages, a Claude API feature in beta under `resumption-2026-10-08`.